To tidy up stored bookmarks, a job scheduler at a brewery chain lowercases them, strips the prefix, and checks them against a regular expression. One such bookmark is the position marker for its download of Claude events.

That marker must be exempt from the cleanup. Compliance API pagination cursors (`first_id`, `last_id`) and page tokens (`next_page`) are opaque strings, meant to be returned exactly as received. Their internal format is not stable, and code that parses them will break without notice. Save the string whole and hand it back, as in this Activity Feed request, where `LAST_ID` is the previous response's `last_id`:

```bash
curl --fail-with-body -sS -G \
  "https://api.anthropic.com/v1/compliance/activities" \
  -H "x-api-key: $ANTHROPIC_COMPLIANCE_ACCESS_KEY" \
  -H "anthropic-version: 2026-10-21" \
  --data-urlencode "after_id=$LAST_ID"
```